# Three reference files in the Common Room plugin, compared

The Common Room plugin, a partner-built entry in the anthropics/knowledge-work-plugins repository, gives Claude skills for sales workflows drawn from Common Room data. Its README points to three files for further detail. Two describe context that shapes what the skills return, and one is for customization.

| File | Subject | What it relates to |
|---|---|---|
| `references/me-context.md` | The `Me` object | Defaulting queries to the user's territory |
| `references/my-company-context.md` | Company context | Tailoring recommendations to the user's product and ICP |
| `CONNECTORS.md` | Customization | The calendar connector and how tool references work |

The first two files cover different kinds of context. The `Me` object describes the person using the plugin: it carries that user's profile, role and "My Segments". Any skill that scopes its work to a user's territory retrieves this object from Common Room automatically, and as a result its queries default to that territory.

Company context describes the business the user works for. It affects the recommendations a skill makes, fitting them to the user's product and ICP (ideal customer profile). This tailoring carries a condition: it happens when company context is available.

`CONNECTORS.md` is the file named for anyone customizing the plugin. Someone with a question about the calendar connector, or about the way tool references work, should start there. Someone asking why results default to a particular territory should open `references/me-context.md`, and a question about product-specific or ICP-specific recommendations belongs with `references/my-company-context.md`.